No text has to be deleted when a single `user` message opens with a note and then carries an async tool's late result, the `tool_result` that comes after a call's running result. Shifting the note below the result is enough, as in this corrected message for the Claude Messages API:

```json
{
  "role": "user",
  "content": [
    {"type": "tool_result", "tool_use_id": "toolu_tests_1", "status": "failed", "content": "2 tests failed."},
    {"type": "text", "text": "Explain what broke."}
  ]
}
```

With the note on top, the same two blocks would return the 400 error `` `tool_result` blocks must come before other content ``.